**Briefing: Running Zoom RTMS in Production**

Zoom RTMS sends meeting, webinar and Video SDK media to a developer's server through a signaling WebSocket, used for control, and a media WebSocket, used for data. Two operational points from the RTMS connection architecture guide in the partner-built Zoom plugin (anthropics/knowledge-work-plugins) concern where workers run and what happens when a socket drops.

**Placement.** An RTMS server URL includes a region code showing where the Zoom server is located. In `wss://rtms-sjc1.zoom.us/...`, for example, `sjc` means San Jose. The guide lists five codes:

| Code | Location |
|---|---|
| `sjc` | San Jose, California |
| `iad` | Washington DC |
| `sin` | Singapore |
| `fra` | Frankfurt, Germany |
| `syd` | Sydney, Australia |

For production, the guide's advice is to send each connection to workers located in the Zoom server's own region, which lowers latency.

**Recovery.** No automatic reconnection exists in RTMS, so the development team has to build it. The pattern shown in the guide listens with `ws.on('close', ...)`, waits `retryDelay` before calling `reconnect()`, and lengthens later waits through exponential backoff with `retryDelay = Math.min(retryDelay * 2, 30000)`. Each close doubles the delay until it reaches the 30-second ceiling.

**Time available.** Each connection has a reconnection window. Signaling allows 60 seconds, and media allows 65 seconds.